**Q: I've gone over our Okta setup for Claude twice and I'm still stuck. What should I send when I ask Anthropic for help?**

Contact the Claude Support team and include two things: your organization's domain and a screenshot of your Okta SAML configuration. That applies whether you're setting up Okta single sign-on (SSO) for a Team plan, an Enterprise plan, or a Console organization. The Help Center article on how to get support is at support.claude.com/en/articles/9015913-how-to-get-support. If your question is about the end-to-end flow, such as domain verification or choosing a provisioning approach, the article "Set up single sign-on" covers those topics.